"Where do we send our answer?" asks a new hire at a company that makes a property-management assistant. He has heard that Anthropic may ask the team to look into certain messages, and he has started drafting an email template for replies.

In Enterprise Frontier Safeguards (beta) on Claude Platform, this exchange runs through files. The request is a Safety Case, and it asks your team to investigate a set of messages. It arrives in your Case bucket, which you select under **Safety Case and Transcript storage**.

1. Anthropic writes the Safety Case as a JSON file, plus a Transcript file for every message it has a copy of.
2. Your team investigates, then writes a response file to that same bucket.
3. Anthropic closes the Safety Case.

Anthropic can also write Safety Notices about your Safety Cases, so his runbook should cover those too.